# Retrying a blocked action after a sandbox prompt closes

If a sandbox prompt in Claude Code closes and the action remains blocked, tell Claude to make another attempt at that same action. A retry is the recovery step for this case, whether you work in the Claude Code CLI, the Desktop app or a cloud session. The message that calls for it is `Sandbox prompt closed`.